**Spec comments: "smart escalation" for a Claude document-editing assistant**

> Draft: "When a request looks difficult, the assistant hands the chat to a stronger Claude model."

Please replace the handoff with an effort change. Moving a conversation to another model starts the prompt cache over, so the stored prefix of a long editing session is lost. The Claude API's per-message form of effort lets us raise the level for one user turn on the same model, and the cached prefix is kept. Its restrictions and the timing of a change need a check against the current documentation.

> Draft: "Effort controls how long the model thinks."

This is too narrow. Effort sets how many tokens Claude spends overall, which covers thinking, text and tool calls. The proportions differ by model, so we can't assume that a raised level shows up only as thinking. Our eval should track the replies and the tool use as well.

> Draft: "Difficult requests are escalated automatically."

The spec needs to say what decides that a request is difficult, because per-message effort depends on something making that choice. We have two cases. Menu actions such as "fix spelling" and "restructure document" carry a task type that the application already knows, so the level can follow from it. Typed instructions carry no such label and would need a classifier.

> Draft: "Classifier overhead is out of scope."

It is in scope. The classifier's wait is part of what the user sits through, and its mistakes count against the design: a hard turn marked routine misses the extra effort, and a routine turn marked hard spends tokens it didn't need. Include both in the measurements.